**New here. What do I actually need to get Claude Cowork running on my computer?**

You need the Claude desktop app and a paid Claude plan. Download the app from claude.com/download, install it, open it, and sign in to your account. The paid plan is a requirement, so make sure your account has one before you try to use Cowork. The desktop app is the version to install if you want Claude to work with files on your machine, since that is where Cowork can handle local files directly. For a step-by-step walkthrough, the Help Center has an article called "Get started with Claude Cowork."